**Pairing session: why a new WIF service account can't act in the staging workspace**

Mira had just made her first service account for Workload Identity Federation (WIF) on Claude Platform and asked Tom to look at it. She was signed in with an admin login and had run this with the Python SDK:

```python
import anthropic

client = anthropic.Anthropic()
client.organization.service_accounts.create(
    name="batch-runner", organization_role="developer"
)
```

"I got back an `svac_` ID," she said. "That's the identity my job's federated token will act as, right?"

"Yes. It's a non-human identity, and `developer` is the role to set. Which workspace does the job run in?"

"Staging. I assumed a new account works everywhere."

"It belongs implicitly to one place, the organization's default workspace. Federated tokens can act in a workspace only when the service account is a member there, so staging needs an explicit membership first."

Tom wrote the Admin API routes in their shared notes:

| Goal | Request |
| --- | --- |
| Read the account | `GET /v1/organizations/service_accounts/{service_account_id}` |
| Update the account | `POST` to the same path |
| See explicit memberships | `GET /v1/organizations/service_accounts/{service_account_id}/workspaces` |
| Add a membership | `POST` to that `/workspaces` path |
| Remove a membership | `DELETE .../workspaces/{workspace_id}` |

"Updating is a `POST`?" Mira asked.

"It is, on the account's own path. The `DELETE` is for memberships, and it names the workspace ID at the end."

She reached for the team's Admin API key to try the membership call, and Tom stopped her. "These endpoints refuse Admin API keys, so `x-api-key` won't get you in. Send your `org:admin` OAuth token as `authorization: Bearer`, and include the API version header."